A small fund's only accountant has one hour to label a long list of unknown crypto addresses and cannot finish them all. He would like to begin with the ones that matter most. The workbook from the `tres-export-3rd-party-contacts` skill, part of the TRES Finance plugin for Claude Code, is already ordered for that. After removing duplicates, the skill ranks addresses by total fiat volume, calculated as inflow plus outflow, from largest to smallest. The reasoning given is that the most active counterparties are typically the ones a user wants to label first, so they belong at the top. Both tabs use this order: "Contacts", where he types names, and "Address details", where the Total USD column shows the sum. Working down from the first row, he covers the highest-volume addresses first.